Where should scoring instructions go in a Claude-based wine-list critic: at the top of each user message or in the system prompt? The developer currently pastes them into the user message and requests results in a fixed output schema. A restaurant group that holds its own safety-data storage is about to sign up.

Placement affects what the group can read. Under Enterprise Frontier Safeguards (EFS) on Claude Platform, Transcripts (readable copies of prompts and responses in the customer's bucket) show user messages, including text the developer adds to them. They leave out the system prompt and output schemas. Moving the scoring instructions into the system prompt takes them out of Transcripts, and the schema is already excluded.

The system prompt still isn't a place for secrets. A customer who holds the bucket and sends requests might infer it, even with no Safety Case.